**Q: Someone left the company and we deactivated their Slack account. That shuts down their Claude Tag routines and clears their data, correct?**

No. Deactivating a member's Slack account deletes no Claude Tag data. Their account link (the link between their Slack account and their Claude account), their direct-message conversations and notes, and their messages in channel transcripts all stay. Claude just no longer responds to that member.

Their routines, the scheduled and run-once tasks they set up, also carry on. Channel routines they created keep running. Routines they set up in one-to-one direct messages keep running until the member is removed from your Claude organization, which is a separate step from the Slack deactivation.